**Q: Session stuck on `requires_action`. Worker is running fine. Will it time out and move on?**

Plan on answering the call, because a Claude Managed Agents (beta) session in that state stays paused until something posts the result. One cause of the `requires_action` stop reason is that the agent called a custom tool, meaning a tool your own code runs, that is declared on the agent but served by no worker or client.

A healthy worker doesn't rule this out. A self-hosted sandbox worker answers only the tools registered with it, and the declaration in the agent's `tools` doesn't supply an implementation. Compare the declared `name` with the tools your worker registers, and register any that are missing. To resolve the pending call, post the matching `user.custom_tool_result` event.